"Build for provenance from day one" is a best practice offered by the Kepler team in Anthropic's April 30, 2026 article on how Kepler builds with Claude. It holds that provenance, the ability to trace an answer back to where it came from, has to shape the entire system and cannot be added at the end. The team's reasoning is that professionals are trained to verify everything. Kepler Finance shows the idea in practice: one click traces a number to its line item, highlighted in the original document.